An investment banking analyst has just added a slide from her firm's template in Python and wants the headline to land in the template's own title slot. The ppt-template-creator skill, part of the financial-analysis plugin in Anthropic's anthropics/financial-services GitHub repository, shows the pattern in the SKILL.md template that it uses for the skills it generates. The python-pptx code loops over `slide.shapes`, checks with `hasattr(shape, 'placeholder_format')` that the shape exposes placeholder details, and writes to `shape.text` when the placeholder's type equals 1, the value for TITLE. Matching on type means that she does not need to look up the title placeholder's idx number for this step.

```python
for shape in slide.shapes:
    if hasattr(shape, 'placeholder_format'):
        if shape.placeholder_format.type == 1:  # TITLE
            shape.text = "Slide Title"
```